Two years of edits have piled up in the prompts behind Nadia's customer-support assistant for a furniture retailer. Much of the wording, including the descriptions of the tools the assistant can call, was written with earlier models in mind, and she wants to find those leftovers without combing through every line alone.

Claude Code 2.1.221 added a `prompt-audit` subcommand to the `claude-api` skill. Its job is auditing prompts and tool descriptions for patterns written for older models. Both kinds of text in Nadia's project fall within its scope: the prompts she sends, and the tool descriptions that go with them. Working in Claude Code 2.1.221, she uses the `claude-api` skill's `prompt-audit` subcommand to check them for such patterns.